**I want to show Claude's tool input live as it's generated. Does that mean giving up the SDK's assembled result and building the JSON myself?**

You can have both, because reacting to fragments and assembling them are independent jobs. Your code can display each fragment on arrival while the Claude SDK's accumulator helper builds the full input. In the Anthropic Python SDK, with `tools` holding a user-defined tool that sets `eager_input_streaming` to `True` and `messages` holding your conversation:

```python
with client.messages.stream(
    max_tokens=65536,
    model="claude-opus-5-6",
    tools=tools,
    messages=messages,
) as stream:
    for event in stream:
        if event.type == "input_json":
            print(event.partial_json, end="", flush=True)
    final_message = stream.get_final_message()

for block in final_message.content:
    if block.type == "tool_use":
        print(f"Complete tool input: {block.input}")
```

The first loop only prints; the SDK supplies the complete `block.input`.